A yoga instructor set up a series of welcome emails in ActiveCampaign that should go out over several days after someone signs up. New students say that nothing arrives, and she cannot tell what went wrong.

This is a job for `automation-builder`, part of the ActiveCampaign plugin for Claude. It designs, troubleshoots and optimizes marketing automations. The plugin listing names four situations for using it: building workflows, setting up triggers (the events that start an automation), creating drip sequences (series of emails sent over time), and debugging why an automation isn't working.

Her broken welcome series falls under the debugging case. If she later wants a new sequence for workshop attendees, `automation-builder` covers designing that as well.